Three confidentiality levels and seven matter types are on offer when a user opens a matter in the regulatory-legal plugin of Anthropic's claude-for-legal repository. The levels are standard, heightened and clean-team, and the heightened level is the one that prompts extra care in cross-matter settings. A matter can be typed as a rulemaking, a comment period, gap remediation, an agency inquiry, an enforcement response, a standing topic or other. Both lists appear in the intake interview of the `matter-workspace` skill.